`getQualityForLayout()` is an example function in the Zoom plugin's video-rendering guide that picks a `VideoQuality` level for the Zoom Video SDK for Web. A spotlighted or active speaker gets `Video_720P`. Otherwise the level depends on the participant count: `Video_360P` for up to 4, `Video_180P` for up to 9, and `Video_90P` thumbnails beyond that.

```javascript
function getQualityForLayout(totalParticipants, isSpotlight = false) {
  if (isSpotlight) {
    return VideoQuality.Video_720P;
  }
  if (totalParticipants <= 4) {
    return VideoQuality.Video_360P;
  }
  if (totalParticipants <= 9) {
    return VideoQuality.Video_180P;
  }
  return VideoQuality.Video_90P;
}
```